Two routes lead to the token needed for calling the Claude API's Service Accounts endpoints, which demand an OAuth access token scoped to `org:admin` and refuse Admin API keys. One route is a workload identity federation rule, with WIF being the abbreviation for workload identity federation. The other is a login command that names the scope explicitly:

```
ant auth login --scope org:admin
```